**Previewing text and thinking signals per thread**

When several agents work inside one Claude Managed Agents (beta) session, each session thread emits events on a separate stream. A client can ask any of those streams for incremental `agent.message` text, for the `agent.thinking` start signal, or for both, exactly as it would at the session level. No thread-specific values exist for this. The opt-in is the same `event_deltas[]` query parameter, applied to each stream connection.

```text
GET /v1/sessions/{session_id}/threads/{thread_id}/stream?event_deltas%5B%5D=agent.message&event_deltas%5B%5D=agent.thinking
```